**Q: Our knowledge base documents get refreshed often, but our instructions and tools for Claude barely move. How do I swap documents without throwing away the cache for the rest?**

Split the system prompt into two text blocks and give each a cache breakpoint (`cache_control`). The rarely changing instructions come first, and the RAG documents follow in a block of their own. Claude prompt caching then lets you update the documents while the instructions cache stays valid, along with the tools cache if the last tool is marked. In a Python SDK Messages API call:

```python
system=[
    {
        "type": "text",
        "text": "You are a helpful research assistant...",
        "cache_control": {"type": "ephemeral"},
    },
    {
        "type": "text",
        "text": "# Knowledge Base Context...",
        "cache_control": {"type": "ephemeral"},
    },
]
```

Anything cached after the documents, such as conversation history, is invalidated by the update.